Sponsored Products campaigns across Walmart Marketplace can be run through Walmart Connect with targeting at the item level and with management of keywords and bids. The Claude marketplace plugin that offers this is Adspirer Retail Media Ads. Its listing states that the budget pacing and wasted-spend controls on the Walmart side match the ones it provides for Amazon Ads.